**Admin methods missing from the `anthropic` crate**

Q: Experienced Rust dev here. I added the Anthropic SDK to script Enterprise Frontier Safeguards customer-owned storage, and the Admin API methods aren't available. Separate package?

A: Same package, but the methods sit behind the `admin` feature, which you have to turn on:

```bash
cargo add anthropic --features admin
```

That enables the Rust SDK's Admin API methods, which customer-owned storage setup for Enterprise Frontier Safeguards (EFS, in beta) relies on. To authenticate, set `ANTHROPIC_AUTH_TOKEN` to an access token with the `org:admin` scope from an account that has the admin role. Unset `ANTHROPIC_API_KEY` as well, since the Rust SDK sends the API key when both variables are set.